`fallback_has_prefill_claim` is a field in the `stop_details` of a Claude API refusal under the fallback credit beta. A value of `true` means that the retry on a fallback model can continue the refused response. With `true`, the unchanged request redeems the credit token as well, unless server or MCP tools ran before the refusal. On some cloud platforms the field can be missing while the token has a value.